**`client.beta.sessions.events.stream` comes before `events.send`**

`client.beta.sessions.events.stream` opens the event stream of a Claude Managed Agents (beta) session. For a session that uses dynamic workflows, the client calls it first and sends the task message second. In the TypeScript SDK, with `task` holding the request text:

```typescript
const stream = await client.beta.sessions.events.stream(session.id);
await client.beta.sessions.events.send(session.id, {
  events: [{ type: "user.message", content: [{ type: "text", text: task }] }],
});
```

The client then reads events until one of two things happens: `session.status_idle` reports `stop_reason` `end_turn` with no workflow run open, or the session terminates. Nothing else ends the loop.